**Q: Our agents have very different levels of access, and my team has to decide where the security effort goes. What principle should guide that?**

Anthropic's Zero Trust for AI agents guide says security investment should match an agent's blast radius, which is the potential damage if something goes wrong. By that measure, an agent with administrative access to cloud infrastructure (an enormous blast radius) warrants more investment than one with read-only access to a single database (a small blast radius). The guide pairs this with a "design for breach" posture, which means assuming that at some point every agent's blast radius will be tested.